**Zooming when a question spans several images**

Comparing two charts means that the magnifying tool must be told which picture a set of coordinates refers to. The Claude Cookbook zoom-tool recipe, written with the Anthropic Python SDK, lets the developer pass all images together as a list:

```python
ask_with_zoom_tool([chart_image, other_chart], "Which of the two charts has more categories?")
```

Claude then identifies its target by zero-based position, so `chart_image` is 0 and `other_chart` is 1. The optional tool argument that carries this number is `image_index`.